**`text_to_embed`: context first, then the chunk**

`text_to_embed` is the string that `ContextualVectorDB` passes on for embedding in the Claude Cookbook guide "Enhancing RAG with Contextual Retrieval" (September 13, 2024). It consists of the Claude-generated context, two newline characters, and the original chunk content, in that order. A comment in the Python code says "append the context", but the format string puts the context ahead of the chunk.

```python
"text_to_embed": f"{contextualized_text}\n\n{chunk['content']}"
```